Before moving a veterinary clinic's appointment assistant to another Claude model, its developer forecasts next quarter's Claude API spend. Most of each request is the same block of clinic hours and booking rules, which bills at a discount when reused, and she copies last year's discount percentage into the new forecast.

That percentage may be wrong for the new model. The discount comes from prompt caching, which bills already-cached input at the cache-read rate. A cache read costs a small fraction of base input, but no single figure holds across Claude models: the fraction depends on the model.

She should open the Pricing page, find the cache-read rate for the exact model she is moving to, and apply it only to input that is shared and byte-stable across requests. Each pet owner's unique message can never cache, so it stays out of that calculation.